Your AWS admins are the people to consult when an AWS account keeps failing verification in the Verification Portal for Claude Platform and the portal's own list of likely causes offers no match. The message on screen is “Couldn’t verify access”. What the admins should look for is a rule that prevents role assumption by any principal outside the AWS organization, which in AWS would be a resource control policy.